**Two teammates got different errors from the Google Cloud command for linking a project in the Verification Portal: "do not belong to a permitted customer" and "not in permitted organization". Two separate bugs?**

They're two wordings of one block. Both come from a domain-restricted sharing policy, a Google Cloud policy that allows IAM grants only to your organization's members. The command from Anthropic's Verification Portal grants a role to Anthropic's verifier service account, and the policy refuses that grant.

The remedy is the same for either wording: your Google Cloud organization admins let the project grant a role to the verifier service account that the command names, and you run the command again. A change to the policy can take up to 15 minutes to apply.